Build failures in a firmware team's Rust command-line tool print walls of linker output, and one engineer wants a plain-English explanation added, using the team's AWS account. The Rust SDK calls Claude in Amazon Bedrock on the `bedrock-mantle` endpoint through the `anthropic::platforms::bedrock_mantle` module, installed with `cargo add anthropic --features bedrock`. `MessageCreateParams::new` takes positional arguments, and their order is model ID, then messages, then max tokens.

```rust
use anthropic::{
    platforms::bedrock_mantle,
    types::messages::{MessageCreateParams, MessageParam},
};

let client = bedrock_mantle::ClientBuilder::from_env()
    .region("us-east-1")
    .build()?;

let question = MessageParam::user("Explain this linker error: undefined symbol _start");
let params = MessageCreateParams::new("anthropic.claude-opus-5-5", [question], 1024);
let message = client.messages().create(params).await?;
println!("{}", message.text());
```

`message.text()` returns the reply text. Access criteria for Claude Opus 5.5 are listed under Amazon Bedrock model access in the AWS console.